**Q: What RNA QC cutoffs does the Bio-Research plugin use on CITE-seq data before totalVI? My samples are mouse, if that matters.**

Mouse is handled. The totalVI reference in the scvi-tools skill of Anthropic's Bio-Research plugin flags mitochondrial genes by the prefix `MT-` for human and `mt-` or `Mt-` for mouse. After calculating quality control metrics with scanpy (`sc`), it keeps cells with `n_genes_by_counts` above 200 and `pct_counts_mt` below 20, then filters genes with `min_cells=3`:

```python
adata.var['mt'] = (
    adata.var_names.str.startswith('MT-') |
    adata.var_names.str.startswith('mt-') |
    adata.var_names.str.startswith('Mt-')
)
sc.pp.calculate_qc_metrics(adata, qc_vars=['mt'], inplace=True)

adata = adata[adata.obs['n_genes_by_counts'] > 200].copy()
adata = adata[adata.obs['pct_counts_mt'] < 20].copy()

sc.pp.filter_genes(adata, min_cells=3)
```